A consultant is planning an integration for an electronics assembler. In her draft she assumes Claude will set up a server, install the link to the client's system, and keep it running.

The `custom-connector` skill in the Claude for Manufacturing plugin rules that plan out. It states the boundary directly: "A Claude skill produces artifacts. It does not stand up and host infrastructure." The artifacts are things such as setup instructions, a wrapper, a view definition, a Zap specification, or an export specification. The skill says this boundary decides how far it can go at every rung of its access ladder, the ranked list of ways to reach a system. It also says that it is not a deployment tool, and that scoping it as one is the most common way to get it wrong. Her plan should expect an artifact from the skill and leave hosting out of its role.